**My connector report shows two conversation counts with the same field name. Is one a duplicate?**

They apply the same measure, but the second has a specific scope. In results from Get Connector Usage (`GET /v1/organizations/analytics/connectors`, Claude Enterprise plan, `read:analytics` scope), `chat_metrics.distinct_conversation_connector_used_count` is the number of distinct conversations in which the connector was used. The field `chat_cowork_unified_metrics.chat.distinct_conversation_connector_used_count` takes that measure for activity recorded while members had Chat and Cowork unified (Cowork's features inside claude.ai chat) turned on.

Two cautions apply to the unified count. When you query a date range with `starting_date` and `ending_date`, the value is approximate, with a typical error under 2%. It is also null on aggregated rows where a distinct count cannot be computed. The parent object is omitted where Chat and Cowork unified is not available.